**Memory tool: client-side responsibilities**

The memory tool is client-side, which in the Claude API means that the developer's own implementation controls storage of the files Claude keeps across conversations. That control extends to security. The reference implementations ship with no built-in access control, so they do not separate one user from another. A system that serves multiple users has to add two things in its tool handlers: a memory directory for each user, and authentication.